Merging two warehouses, a wine importer needs one network dropped and two added among those permitted to reach Claude. The developer fears ending up halfway, with the old range gone and the new ones missing.

A single write to the IP allowlist Admin API (beta) rules that out: `update()` in the Python SDK saves all of its changes or none of them. Each range must be written in the allowlist's entry format, and the call sends the complete list that should exist afterward.

```python
client = anthropic.Anthropic()
current = client.beta.organization.ip_allowlist.retrieve()

allowlist = client.beta.organization.ip_allowlist.update(
    ip_ranges=["203.0.113.0/24", "198.51.100.0/24", "2001:db8::/48"],
    ip_ranges_version=current.ip_ranges_version,
)
```

The response holds a new `ip_ranges_version` and the new list sorted as text, so it comes back as `198.51.100.0/24`, `2001:db8::/48`, `203.0.113.0/24`. This assumes that the dropped range is idle; replacing a range in use has its own procedure.